**How many cases does a scan error handler need?**

Four cases cover a plugin content scan that ended in an error in Claude Platform's Plugins API. Three are strings, for a bad archive, an unfinished scan and an unavailable scan or result: `scan_invalid_archive`, `scan_did_not_finish` and `scan_unavailable`. The fourth is `null`, which means that a compliance configuration prevented the scan. The spelling of the strings depends on the request. With the `ce-plugins-2026-09-01` beta, hyphens replace underscores, as in `scan-invalid-archive`. All four appear in the `reason` field of `content_scan` when `status` is `errored`.